**Architecture review minutes: adopting Claude prompt caching across products**

*Item 1: which workloads qualify.* Prompt caching lets the Claude API resume from a stored prompt prefix, lowering cost and latency. The group matched its services against the four cases where the feature is especially useful. The ticket classifier carries many examples. The catalog assistant loads a large body of background information. The nightly summarizer repeats one task under consistent instructions. The support chat holds long multi-turn conversations.

*Item 2: who has to change code.* Services built on the Messages API must opt in by adding `cache_control`, either at the top level of the request or on blocks. The service built on Managed Agents needs no change, since caching is always on there. Its entries default to a 5-minute lifetime, and the session's usage shows cache reads and writes.

*Item 3: platforms.* The feature is stable on all seven of these:

1. Claude API
2. Claude Platform on AWS
3. Amazon Bedrock
4. Amazon Bedrock (bedrock-runtime)
5. Claude Models on Google Cloud (Anthropic managed)
6. Claude Models on Google Cloud (Google managed)
7. Microsoft Foundry

*Item 4: what the cache holds.* Prompt caching is eligible for zero data retention (ZDR), although restrictions apply to Covered Models. Neither prompts nor Claude's outputs are stored. KV cache representations and cryptographic hashes stay in memory for the cache TTL, which is the entry's lifetime, and are promptly deleted after it expires.

*Action.* Owners of the Messages API services will add `cache_control` to their requests.